**Building a meeting feature from its header file**

A C++ developer adding a feature to a Zoom Windows Meeting SDK app can work through a fixed sequence: open the header that declares the feature, write a listener class for its events, and then obtain the controller, pass it the listener through `SetEvent`, and invoke its methods. Muting and unmuting audio is the worked case for this sequence, with `IMeetingAudioController` as the controller and `AudioEventListener` as the listener. It appears in `sdk-architecture-pattern.md`, the architecture guide of the partner-built Zoom plugin in anthropics/knowledge-work-plugins.

```cpp
audioCtrl->SetEvent(new AudioEventListener());
audioCtrl->UnMuteAudio(0);
```